**A mistyped Inspector option does not stop a stdio run**

Typing `--tool-agr` in place of `--tool-arg` while the MCP Inspector CLI client spawns an ad-hoc stdio server produces `warning: --tool-agr was passed to the server; did you mean --tool-arg?` on stderr, and the run goes ahead. The typo ends up on the server's command line, since with this kind of target the CLI forwards every flag it doesn't define to the server command and warns about those resembling its own options.